# Decision guide: `Enter`, `Ctrl+Enter`, or `Esc` while Claude Code is working

You are in an interactive Claude Code session, Claude is mid-turn, and you may have messages in the queue (entries submitted earlier in the turn) and a draft (unsent text in the input box). Choose the key by what you want to happen.

**The text can wait.** Press `Enter` to add the draft to the queue without interrupting.

**The queue should go out now, followed by the draft.** Press `Ctrl+Enter`, which requires Claude Code v2.1.275 or later. Queued messages are sent right away, and the draft is queued behind them. The effect on the turn varies:

| Situation when you press the key | Result |
| :- | :- |
| A `!` shell command is queued ahead of your messages | The turn is interrupted |
| Claude is running shell commands, subagents, or other work that can move to the background | The work moves to the background and keeps running, and Claude reads your messages in the same turn |
| Claude is only writing a response, or running something that can't be backgrounded | The turn is interrupted and your messages are sent next |

Before v2.1.281, the key interrupted the turn in the second row as well. In shell mode, where the input starts with `!`, the key only queues your command.

**The turn should stop, but the draft isn't ready.** Press `Esc`. Claude Code interrupts the turn and leaves the draft unsubmitted. It does not discard the queue: whatever you queued is kept and sent right away.

**Your terminal doesn't report extended keys.** There, `Ctrl+Enter` arrives as plain `Enter` and merely queues the draft. Use `Ctrl+X Ctrl+S`, which works in any terminal. Both are bindings of the `chat:sendNow` action.